**Why uploads use more memory on Foundry**

Hana operates a small Ruby worker that uploads large documents for Claude. After her team switched it to Microsoft Foundry, the memory graph began to jump whenever a big file went out, and she started looking for a leak.

This pattern matches how `Anthropic::FoundryClient`, the Anthropic Ruby SDK's client for Claude in Microsoft Foundry, handles uploads. Foundry requires a `Content-Length` on the request. For that reason the client does not stream a file upload. It holds the upload in memory while sending it. Skill uploads are treated the same way.

Hana stops hunting for a leak and plans around the behavior. She sizes the worker's memory with her largest files in mind and limits how many uploads it runs at once, since each one occupies memory for as long as it is being sent.